**Claude Tag in Slack: before and after August 13, 2026**

Claude Tag is a Claude product that replies in Slack channels, and one of the decisions it makes is whether to say anything at all. Anthropic changed how it makes that decision in an update announced in the Claude changelog on August 13, 2026. The entry is labeled beta and lists Slack as the surface, with Team and Enterprise as the account types.

| | Before the update | After the update |
|---|---|---|
| What is judged | Each Slack message on its own | The message in light of the whole channel |
| Context used to decide | The individual message | Context from across the entire channel, Claude Tag's memory, and the user's standing instructions |

The order of operations is the main difference. Under the new behavior, Claude Tag reads the whole channel first and only afterward decides whether to jump in. Anthropic summed this up in one sentence: "Claude Tag reads the room before it jumps in."

Anthropic also attached a number to the change. It says Claude Tag became about 30% better at knowing when to respond and when to stay quiet. The figure is approximate and is Anthropic's own claim. It covers both outcomes of the decision, so staying silent at the right moment counts alongside replying at the right moment.